The `confirm` option of the browser toolset (beta, in Anthropic's Python and TypeScript SDKs) takes a callable that acts as an approval hook. Once you pass one, the SDK invokes it ahead of every call that is about to run, whichever member (browser action) Claude chose. Its return value decides the outcome. `True` in Python or `true` in TypeScript lets the call go ahead, while `False` or `false` refuses it. Leave the option out and the SDK asks nothing before running calls.